**We attach Claude Tag Bundles to channels, workspaces and the whole org. Which one decides a request?**

The narrowest level that has a match decides. In an Anthropic-hosted environment, Agent Proxy, which applies domain entries to Claude's requests, goes through four levels and quits at the first one holding a domain entry (an allow or block rule) or a Bundle credential that matches:

1. Bundles on the Slack channel. A claude.ai rule that applies one Bundle across many channels counts here.
2. Bundles on that channel's workspace.
3. Bundles on your Slack defaults, which span all workspaces.
4. Bundles attached more broadly, for example to your organization.

You manage the entries with the Claude Tag API, a beta offered only to Claude Enterprise organizations.